**Simple ticket-tagging calls on Claude Fable 5.1 feel slower and pricier than such an easy job deserves. What should I adjust first?**

Look at effort, the primary control for trading intelligence against latency and cost on Claude Fable 5.1. It has five levels: `low`, `medium`, `high`, `xhigh`, and `max`. The default is `high`, so that is what your tagging calls use unless you've changed it. Treat `high` as the baseline, run the other four levels through your own evals, and compare quality, speed, and cost. Where the evals show that quality holds at `medium` or `low`, step down to that level for the tagging workload.